What should each summary contain, and how will anyone tell whether it is good? A developer who has decided that Claude suits a legal summarization project answers those two questions ahead of any build work. Listing the wanted information settles the first question, and choosing standards for judging quality settles the second. These are the two preparation steps for legal summarization with Claude: determining the details to extract and establishing success criteria.